**Does the style guide apply to every team's language?**

A platform engineer at a bike-share company is writing internal guidance for teams that generate long city operations reports. All teams cache prompts and continue replies that stop short, but they code in different languages, and she wants to know who needs which instruction.

The relevant feature is Resumable Messages, in beta, which continues a paused turn through a resumption token. With prompt caching on Claude Models on Google Cloud (Google managed), exactly four SDKs follow a special rule: Python, Go, Java, and PHP. Teams on those send an identical `max_tokens` on each request of a turn, and this replaces arranging the request body.

Everyone else follows the general rule, with `messages` ahead of `resumption` and other changing top-level fields. C# isn't among the four, even though it shares Go's `MaxTokens` spelling.